Camila, a product analyst, used to switch her database connection on in Claude Code by typing `@` followed by the MCP server's name. An MCP server is a connection that supplies extra tools to Claude. After an update in January 2026, that trick stopped toggling anything, and she suspected that her setup had broken.

The cause was a deliberate change. Claude Code 2.1.6 (January 13, 2026) removed the ability to @-mention MCP servers to enable or disable them. The replacement was a slash command that takes the server's name:

```text
/mcp enable <name>
```

Her server was called `warehouse`, so she typed `/mcp enable warehouse` in the session and used that command from then on.